A hobbyist programmer told an Anthropic research survey how he felt about AI tools, then asked himself whether his opinions would be studied alone or set beside the way he uses Claude.

The survey was part of Anthropic Interviewer, the research survey tool on consumer products such as Claude Free, Pro and Max. For sessions completed on or after September 29, 2026, Anthropic may combine a participant's interview responses with summaries of that person's Claude usage data. Those summaries are aggregated and privacy-preserving. Anthropic's aim is to better understand how the perspectives people share relate to the ways people use Claude. The analysis is carried out with automated techniques that group related responses together. His answers may therefore be analyzed together with such summaries of his usage.